Role and seat tier are two separate attributes of a member in a Claude for Government organization. The role decides what the member can manage. The seat tier decides which models the member can use and how much they can use them. Because the two answer different questions, management rights come from the role and model access comes from the seat tier.